**The jwt-bearer grant request from Claude Tag**

`urn:ietf:params:oauth:grant-type:jwt-bearer` is the `grant_type` that Claude Tag's federated agent access sends to a connected authorization server's token endpoint. The request is a form-encoded `POST` with the header `Accept: application/json`. Claude's identity token goes in `assertion`, and `resource` and `scope` are included if you set them:

```
grant_type=urn:ietf:params:oauth:grant-type:jwt-bearer&assertion=<identity token>
```

Neither a `client_id` nor a client secret is sent, so the endpoint has to accept the grant without client authentication.